Shared request-building code that adds the same fields for every Claude model can fail on older ones. Suppose a wrapper attaches a US-only inference setting to all calls and then routes one to Claude Haiku 4.5. That call comes back with a 400 error, because models released before Claude 4.6 have no support for the setting and are always billed at standard prices. The fix is to leave `inference_geo` out of requests to any model earlier than Claude 4.6.